When a mathematical goal resists proof over several rounds, a run could lower its target to something easier. In the math-proof plugin from Anthropic's claude-plugins-official repository, the judge that plans each round is told not to do that: difficulty is not a reason to adopt a weaker goal, and only a return to a previously proved goal is exempt. Partial progress toward a goal that was never reached is handed to the proof-writing steps, which present it as it stands. This instruction is part of the plan brief of the `/math-proof:siege` skill.